# Plan review: using Claude Enterprise Analytics to understand a team's use of Claude

An admin of a Claude Enterprise organization drafted the plan below. Reviewer comments follow each line.

> **1.** Read the smart reports that should already be waiting in Analytics.

*Needs a change.* Smart reports are off by default, so none will be there until the feature has been turned on. They are reports that Claude writes to describe how a team uses Claude.

> **2.** Treat the smart report as a full record of the team's sessions.

*Needs a change.* A smart report draws on a sample of the team's sessions. Describe it that way when sharing it.

> **3.** Pass the smart report to managers as input for annual performance ratings.

*Remove this step.* Smart reports weren't designed to evaluate individual performance or to inform employment decisions, and they shouldn't be used for either purpose.

> **4.** Ask members what they use Claude for by building a form somewhere else.

*Suggestion.* Analytics has a feature for this. Surveys are short questions that you create in Analytics, and members respond to them inside Claude, which gives you their answers in their own words.

> **5.** Wait for an analyst to chart our usage before the planning meeting.

*Suggestion.* Try Analytics chat first. You put a question about the organization's analytics in ordinary language, and it returns a chart together with a short summary.

**Revised plan:** turn on smart reports for a sampled, team-level picture, create a survey for members' own accounts, and use Analytics chat for quick charts.